A chat interface that streams replies might drop its "request declined" message once automatic fallback is set up, on the assumption that another model will always step in. That assumption fails for streams. The Anthropic SDK component that performs the fallback, the refusal-fallback middleware, can pass a refusal straight to your code on a streaming request instead of trying again, even with a fallback model still left. Keep the branch that checks for `stop_reason: "refusal"` in any streaming path through the beta Messages client (`client.beta.messages` in Python).